An engineer on a shipping-label support bot plans to hard-code a long password that the servers send whenever they talk to Anthropic's authorization server, `auth.claude.com`. Merchants will soon pay for the bot's Claude usage from their own Claude organizations, using Linked billing (beta, Claude API).

What the back end sends is a client assertion. This is a short-lived JWT that the company's identity provider issues to the back end, and it proves that a request to `auth.claude.com` comes from the app.

Lifetime is the setting to get right. Whoever intercepts a client assertion can use it until it expires, so a shorter life leaves a smaller window for misuse. The lifetime must also fit within the issuer's maximum lifetime, which is 1 hour by default. The engineer drops the password idea and configures the identity provider to issue assertions that expire quickly.